# Design Note: Claude for Financial Services Skills in a Deal Workflow

**Context.** A deal team needs three deliverables: clean numbers from a data room, a peer benchmark, and short profiles for a buyer list. Claude for Financial Services Skills supply the expected structure of such documents, so the team spends its effort on judgment calls. The set has six Skills: comps analysis, DCF modeling, initiating coverage research, strip profile/business overview creation, due diligence data pack creation and earnings analysis. They are in research preview and require waitlist access. This workflow uses three.

**Stage 1: due diligence data pack creation.** The Skill extracts key information from CIMs (confidential information memorandums), offering memorandums and other diligence materials, with SharePoint or Egnyte as suggested sources. It builds structured Excel packs of financials, customer lists and contract terms. Outputs are a standardized data pack with historical and projected financials, an executive summary of key investment metrics, and normalized data for comps analysis and modeling, which is why it runs first.

**Stage 2: comps analysis with public/private peers.** The target is compared with selected peers in benchmarking tables whose valuation multiples and operating metrics auto-refresh with live data. The team gets an Excel spreadsheet plus a write-up of peer selection rationale and key insights. Suggested data are public fundamentals from FactSet/CapIQ/Daloopa, and private fundamentals and M&A transactions from PitchBook.

**Stage 3: strip profile/business overview creation.** This Skill writes 1-2 page company summaries for pitch books and buyer lists. It delivers a profile presentation with executive summary, a business overview with key metrics and positioning, and an investment thesis summary with growth drivers and risks. FactSet/CapIQ/Daloopa are suggested for public companies and PitchBook for private company fundamentals and developments.